**When is a 403 on an EFS mark worth escalating?**

*I run on-call for a platform that offers Enterprise Frontier Safeguards. I want a rule for which eligibility errors deserve a ticket and which to ignore.*

The rule depends on how your customers get Enterprise Frontier Safeguards (EFS).

If your customers apply to Anthropic directly, your platform doesn't receive the eligibility list and doesn't mark customers as eligible. In that arrangement, a 404 error on the request for the newest list version and a 403 error on a mark are expected. Neither needs a fix, so neither needs a ticket.

If your customers don't apply directly, a 403 error on a request that marks a customer does deserve escalation: ask your Anthropic account team about it.